# Questions and answers: business workstreams in the legal integration tracker

These answers concern the integration-management skill in Anthropic's corporate-legal plugin (claude-for-legal repository), a tracker for legal work after an M&A closing.

**Does the skill run the IT or HR integration?**
No. It does not manage business integration workstreams, and it names IT, HR, finance and real estate as such. It records the points where legal touches those workstreams and raises a flag when legal input is needed. Ownership remains with the business function.

**Why might earn-out dates appear in a legal tracker?**
They are there for reference. Earn-out milestones and payment dates are entered as reference dates, and their owner is set to finance. The skill does not follow earn-out performance.

**How does news from another team reach the tracker?**
A workstream owner, or outside counsel, can send a status document for an upload update. The skill tells Claude to match the items in it to tracker entries by counterparty name or workplan item description and to update the status fields. Items without a match are flagged as possible additions.

**Where can a reader see who owns a workplan item?**
The CSV export shows it. That file has one row for each item and a `section` column identifying the section, with other columns that differ from section to section. Workplan rows use these:

```
id, phase, description, owner, workstream, priority, deadline, status, blocker
```

The `owner` and `workstream` columns are both part of that list.